**Before I pitch Claude Platform on AWS to my team as a Bedrock replacement: where is it available, and what happens account-wise when we sign up?**

On location, Claude Platform on AWS is offered in all AWS commercial regions. Amazon Bedrock works differently, since its availability follows the Amazon Bedrock regions list.

On accounts, signing up provisions a new Anthropic organization for you. That is a real change from Bedrock, where neither `bedrock-mantle` nor `bedrock-runtime` requires an Anthropic organization at all. Mention one limit in your pitch: if your company already has an Anthropic organization, it can't be converted into a Claude Platform on AWS organization. The one you use on this platform is the new one created at sign-up.